**Q: Does Claude's Fibery plugin have anything for charts, comments or attachments?**

All three are represented in the tools listed for the Fibery plugin in the Claude marketplace. For tabs, there are `add_chart_tab`, `add_metric_tab` and `add_table_tab`, so charts are one of three tab types named, alongside metrics and tables. Comments also have three tools: `add_comment`, `add_inline_comments` and `add_suggestion_comments`. On the file side, the plugin lists `add_file_from_url` and `attach_files`. These sit alongside the plugin's other tools for creating databases, fields, automations and reports in a Fibery workspace.